**Does the Zoom plugin for Claude have a ready-made example of a webhook receiver?**

Yes. The Zoom plugin, in the partner-built folder of Anthropic's knowledge-work-plugins GitHub repository, has an example file named webhook-server.md inside its rest-api skill, at `partner-built/zoom-plugin/skills/rest-api/examples/webhook-server.md`. The file describes itself as a production-ready Express.js server for receiving Zoom webhook events. It covers two checks: CRC (Challenge-Response Check) validation, which answers the request Zoom sends when a webhook URL is added or changed, and HMAC signature verification, which confirms that a request came from Zoom. For comprehensive webhook documentation, the example sends readers to the plugin's webhooks skill.